How a metric is defined and calculated, and which dashboards relate to a data domain, each get a table in reference files built with Anthropic's Data Analyst plugin. Metrics are listed with a definition, underlying table, formula and caveats. Dashboards, where applicable, follow this layout:

```markdown
| Dashboard | Link | Use For |
|---|---|---|
| [DASHBOARD_1] | [URL] | [DESCRIPTION] |
```

In the data-context-extractor skill's Domain Reference File Template, these two tables are headed Key Metrics and Related Dashboards.